**Once I've pasted my cluster's keys into the Claude federation issuer, Anthropic keeps them in sync automatically, right?**

It doesn't. With `inline` JWKS keys on a Kubernetes federation issuer in Claude API Workload Identity Federation, keeping them current is your job. When the cluster rotates its service account signing key, you have to update the issuer, and until you push the new JWKS, token exchanges fail with a signature error.

Rotation is rare and typically happens only during cluster upgrades. After one, refetch the keys from inside the cluster:

```bash
kubectl get --raw /openid/v1/jwks
```

Then update the issuer with the contents of the returned `keys` array, without the surrounding `{"keys": [...]}` wrapper.